**Mock interview: write a backfill for the Activity Feed**

*Interviewer:* Sketch a loop that copies history from the Compliance API Activity Feed, moving toward older entries.

*Candidate:* I begin from a stored cursor if one exists. Otherwise I leave out `after_id` and start from the beginning.

```text
cursor = stored_cursor
loop:
  if cursor is not null:
    page = GET /v1/compliance/activities?after_id={cursor}&limit=100
  else:
    page = GET /v1/compliance/activities?limit=100
  store(page.data)
  if page.last_id is not null:
    cursor = page.last_id
  if not page.has_more: break
persist(cursor)
```

*Interviewer:* A page arrives with 37 entries. Are you done?

*Candidate:* Not on that evidence. A response can hold fewer than `limit` activities while `has_more` is `true`. The loop exits only when `has_more` is `false`.

*Interviewer:* Why is `persist` the last line?

*Candidate:* The final `last_id` stands for every page before it, so I save it only after all of those pages are stored.

*Interviewer:* The tenth request times out.

*Candidate:* A timeout, a 5xx, or a network error doesn't move my position. The cursor came from a page that returned successfully, so it stays valid and I resend the identical request. Page tokens on the local session endpoints are the exception over longer pauses, but the feed is not one of those endpoints.

*Interviewer:* Could you decode the cursor to show a progress bar?

*Candidate:* No. Cursors and page tokens are opaque strings. The internal format isn't stable and parsing it will break without notice, so I pass the value back exactly as received.